**Every single Claude call shows a cache write and zero reads. I marked the block holding whatever the visitor typed into our search box. Did I break something?**

Nothing is broken, and `cache_control` is safe to use anywhere in a Claude API prompt, but that placement can't produce hits. A cache breakpoint marks the end of the prefix that prompt caching stores. When the marked block changes on every request, as a visitor's arbitrary input or a timestamp does, each call writes a fresh entry and never hits one. Move the breakpoint to the end of the stable prefix, meaning the last block that stays identical from call to call, such as your fixed system instructions. The visitor's text then comes after the breakpoint, and later requests can read the cached part.